When a Claude Code `Notification` hook on macOS shows nothing, with no error and no permission prompt, check whether the Script Editor app is allowed to send notifications. Get Script Editor listed in the settings by running the following in Terminal one time, which displays nothing at first:

```bash
osascript -e 'display notification "test"'
```

Then enable Allow Notifications for Script Editor under System Settings > Notifications and rerun the test. Script Editor matters because it is the built-in app that delivers notifications for `osascript`.